**Turning a hand-started session into a scheduled one**

A session that was first launched by hand with a repository, a vault and a spending cap can move to a schedule without reshaping those settings. In Claude Managed Agents (beta header `managed-agents-2026-04-01`), the optional session config from CreateSession, including `resources`, `vault_ids` and `budget` (whose `amount` counts cents, `"2500"` being $25.00), is supported in the same manner on CreateDeployment, the request that defines a deployment firing sessions.

```json
"resources": [
  {
    "type": "github_repository",
    "url": "https://github.com/owner/repo",
    "authorization_token": "ghp_..."
  }
],
"vault_ids": ["vlt_abc123"]
```